**Sprint Backlog: Preserved-Thinking Tickets Ordered by Tier**

Team context: a data-analysis agent on the Claude API, running Claude Mythos 5.1. That model has preserved thinking, so editing anything ahead of a `thinking` block invalidates the block. Each cause got a tier before estimation: 0 Fine, 1 Accidental, 2 Fixable, 3 Recurring, 4 Stop. Tiers 0-2 close with one change. Tiers 3-4 recur in every conversation that reaches them, so they are measured before a decision.

**Ticket A (Tier 1).** The system prompt shows live queue depth, re-rendered per request. Delete it; the product does not need it.

**Ticket B (Tier 1).** Stored messages drift after a round trip through our domain model. Remove the drift.

**Ticket C (Tier 3).** Background compaction: a second request writes a summary while the session continues, and the summary is swapped in later. This shape, like tail-kept compaction, becomes append-only under the `compact-2026-09-04` beta (on-demand compaction). If we stay off the beta, the recommended design is simple compaction performed synchronously.

**Ticket D (Tier 3).** Rolling truncation, plus a pinned schema document rewritten every turn. Without that beta, none of these Tier 3 patterns has an append-only client-side form. Measure the drops first, then pick one: send `drop_block` (discard the mismatched thinking instead of failing) from the swap onward, or strip thinking from the turns we keep.

**Ticket E (Tier 4).** The audit flagged a missing predecessor and an unrecorded strip-and-retry. There is no workaround for either, so the ticket's only acceptance criterion is that the harness stops doing them.